**Is there any way for a workload to mint its own admin service account and then use it in an `org:admin` rule? Asking while reviewing our Claude WIF setup.**

A federated token, which acts as a service account under Workload Identity Federation (WIF), can't do that. It is barred from setting `organization_role` to `admin`, whether the account is new or existing, and the bar holds even when the account is `admin` already. Only the Claude Console or an interactive token, obtained from a person's own `ant auth login`, can set that role.

Since a rule with `oauth_scope: org:admin` must target a service account whose `organization_role` is `admin`, that account has to come from one of those two routes. The `org:admin` rule itself is created in the Console, because OAuth callers can't create rules with that scope.